Enterprise Frontier Safeguards (EFS), a beta offering, is Zero Data Retention for eligible organizations that use Claude's most capable models, such as Claude Fable 5.2. On Claude Platform, its scope is the workspace as a whole. After EFS takes effect for a given workspace, every request sent to that workspace falls under it, whichever model the request calls. The scope cannot be narrowed to one model or to a subset of requests inside that workspace.